How content reaches Claude deserves a check when a project targets the `InvokeModel` or `Converse` API on Amazon Bedrock. A recipe app that passes a link to a dish photo, or a study tool that passes a link to a document, is using a route that the `bedrock-runtime` endpoint lacks. Two input sources are unsupported on that endpoint: one is the Files API, and the other is URL sources for images and documents.